Claude for Google Workspace, Anthropic's beta add-on for Google Docs, Google Sheets and Google Slides, is started from the Extensions menu once it has been installed. The user opens a file and chooses Extensions, then Claude, then Open Claude. Installation has to be complete before these steps apply.